Hand-written arrays keep causing typos in a beekeeping-supplies shop's PHP codebase, and the lead developer wants a proper object for telling each Claude run which assistant, and which revision of it, to use.

The Anthropic PHP SDK has one for Claude Managed Agents, where agents are versioned configurations and sessions are runs that reference them. `BetaManagedAgentsAgentParams::with()` is the typed form of the session's `agent` argument, and it carries both the ID and the version:

```php
$session = $client->beta->sessions->create(
    agent: BetaManagedAgentsAgentParams::with(id: $agent->id, version: $agent->version),
    environmentID: $environment->id,
);
```

When naming a version is unnecessary, the shorter `agent: $agent->id` is also accepted. In both cases the agent must already exist. The call as written needs PHP SDK 1.0.0 or later, since earlier versions require a `type:` argument on most `::with()` calls. The class's namespace for the `use` line should be checked in the PHP SDK repository.